Whether a URL found in a custom tool's result may be fetched by web_fetch depends on a setting of the Managed Agents agent on Amazon Bedrock. If the setting was never given, its value is null and all custom tools' results count as URL contributors. Terraform users read it through the Anthropic provider's `anthropic_beta_bedrock_agent` data source, at the read-only path `tools.agent_toolset_20260401.configs.web_fetch.url_sources.client_tool_results`.